**What should I collect from Azure before I sit down to register a Key Vault key with Claude?**

Gather three values: the vault URI, the key name, and the tenant ID. The person who adds a customer-managed encryption key (CMEK) in Claude needs all three, whether the organization is on Claude Platform or Claude Enterprise. The key name is the one you gave the key in Azure Key Vault. The other two come from the vault itself, and this Azure CLI query prints them as `uri` and `tenantId`:

```bash
az keyvault show --name <your-vault-name> \
  --query "{uri:properties.vaultUri, tenantId:properties.tenantId}"
```

You don't need to bring a client ID, because that field in Claude's dialog box is left empty.